Between job sites, Marisol, who runs a small landscaping business, used to text Claude from her phone and have it work on quotes on her office computer. She looked for that option in Claude Desktop recently and couldn't find it.

What she had been using was Dispatch in Claude Cowork, a limited beta feature that let a person message Claude from a phone and have it work on their computer. Dispatch has been retired. Once it turns off for an account, it no longer appears in Claude Desktop or on the web.

For future work, Marisol can look at the new version of projects (beta, rolling out gradually) or Cowork in the cloud. Neither one matches Dispatch feature for feature.